**Q: How should I shape the data for a new UI state in the email agent demo? My draft is nested five levels deep and I was planning to patch individual fields.**

Change both plans. The email agent demo in anthropics/claude-agent-sdk-demos recommends four practices for state design: keep state flat rather than deeply nested, use immutable updates that always replace the entire state object, define TypeScript interfaces for the state, and always provide sensible defaults as the initial state.

```typescript
interface MyState {
  items: Array<{ id: string; name: string }>;
  count: number;
}

export const config: UIStateTemplate<MyState> = {
  id: 'my_state',
  name: 'My State',
  description: 'Items and a running count',
  initialState: { items: [], count: 0 }
};
```

When an action or listener updates this state, it passes a whole replacement object:

```typescript
await context.uiState.set('my_state', { ...state, count: state.count + 1 });
```